**Q: The right chunk is usually somewhere in my results, but not always on top. Is there a metric for ordering?**

Mean Reciprocal Rank (MRR) @k covers that. In the Claude Cookbook's retrieval augmented generation (RAG) guide, MRR measures how well a retrieval system ranks relevant information. It tells you how quickly a user who starts reading from the top of the retrieved results would find what they're looking for.

MRR ranges from 0 to 1. A score of 1 is perfect and means the correct result always comes first, and a higher value indicates better ranking. In the guide's recorded run, average MRR rose from 0.74 for the basic pipeline to 0.87 after improvements that included summary indexing and re-ranking with Claude.